An engineer at a hotel booking company wants to package the firm's guest-reply playbooks so that an agent can reuse them. Before designing anything, she needs to know whether this is available on the cloud her company already uses and how mature it is.

The feature is skills in Claude Managed Agents: reusable, filesystem-based resources that give an agent domain expertise. Its status is beta, and the beta header is `managed-agents-2026-04-01`.

Four platforms support it, each in beta:

- Claude API
- Amazon Bedrock
- Claude Platform on AWS
- Claude Models on Google Cloud (Anthropic managed)

One platform differs in how skills are delivered. On Amazon Bedrock, agents get skills from folders, without the Skills API or a GitHub repository, so a Bedrock design should plan for that route.